Logging code that walks through the messages of Anthropic's Claude Messages API weather example meets both a string and arrays in the same field. The question "What should I pack for Lands End today?" is bare text. Claude's tool call comes as a list of `thinking` and `tool_use` blocks, the forecast as a list with a `tool_result` block, and the answer as a list with a `text` block. The field holding all of these is `content`.

```json
{
  "role": "user",
  "content": [
    {
      "type": "tool_result",
      "tool_use_id": "toolu_01T1x1fJ34qAmk2tNTrN7Up6",
      "content": "Morning fog, then sun. High of 64°F, wind 15 mph."
    }
  ]
}
```